`webrtc: true` is the initialization option that enables WebRTC mode in the Zoom Video SDK for Web. The Zoom plugin's video-rendering guide marks it as required for HD video, meaning the 720P and 1080P quality levels. It is passed to `client.init()` together with `patchJsMedia: true`, after which higher qualities can be used with `attachVideo()`.

```javascript
await client.init('en-US', 'Global', {
  patchJsMedia: true,
  webrtc: true,  // Required for HD video
});
```